`name` is the one required attribute of each entry in the `only.tools` and `except.tools` lists under `web_fetch.url_sources.server_tool_results`, part of the `anthropic_beta_agent` resource in the Anthropic Terraform provider. These lists select which tools' results supply URLs that a Managed Agents agent may fetch. The value is a string holding the tool's name, and it is compared exactly: upper and lower case letters count as different. The accepted values here are "web_search" and "web_fetch".

```terraform
server_tool_results = {
  only = { tools = [{ name = "web_search" }, { name = "web_fetch" }] }
}
```